Exa MCP is described on its Claude marketplace listing as a way to find the best code examples and documentation. The listing says that it searches billions of GitHub repos, docs sites and StackOverflow, and it gives the aim of this search as supplying fresh coding context. Exa MCP is the name the listing's description uses for the Exa connector, which can be added to Claude.